AWS's documentation is the setup guide for Claude Managed Agents memory stores on Amazon Bedrock. Memory stores give an agent memory that outlasts a single session, and on Bedrock they are in beta for all models. Besides following AWS's steps, send memory store requests with the beta header `managed-agents-2026-04-01`. The `agent-memory-2026-07-22` header used on other platforms should not be sent to Bedrock.